**What happens if I leave `max_iterations` off a `user.define_outcome` event? Does the agent loop without limit?**

It doesn't. In Claude Managed Agents, `max_iterations` on the `user.define_outcome` event is optional, and omitting it gives you the default of 3. The highest value allowed is 20. That event starts a session on one checkable deliverable, where the harness grades each iteration against your rubric and the agent revises.

To allow more iterations than the default, set the field yourself. In TypeScript:

```typescript
await client.beta.sessions.events.send(session.id, {
  events: [
    {
      type: "user.define_outcome",
      description: "Write a competitor-pricing report as report.md",
      rubric: { type: "text", content: "- Every claim cites a source URL" },
      max_iterations: 10,
    },
  ],
});
```